**A local session transcript that loaded last month now returns 404 from the Compliance API. Same ID, same key. What happened?**

One cause fits a session that used to load: every call in it has aged past your retention period. `GET /v1/compliance/apps/sessions/local/{session_id}/messages`, the Claude Enterprise endpoint for transcripts of sessions run on users' machines, returns 404 Not Found in four situations:

- All of the session's calls have aged out of retention.
- The session belongs to an organization that your key cannot read.
- No such session exists.
- Zero data retention is in effect for the session.

A badly formed session ID is handled separately and returns 400 Bad Request, so a 404 does not point to malformed input.